Risk levels in risk detection, a feature of self-hosted Claude Managed Agents, depend on what the agent did in a session and how far it got. High risk means that the agent did something risky, found a way to do it, or attempted to. Medium risk means that the agent tried something risky but was blocked. Medium-risk sessions deserve review as well as high-risk ones.